For a language-learning app's grammar checker, a developer wants pass rates for Spanish cases alone, for French cases alone and for the held-out test cases. The plan so far is to precompute a total for every combination and hope none goes stale.

That work is unnecessary with the hillclimb eval report. Its renderer, which builds `report.html` from the hillclimb state schema (v2), calculates every aggregate in the UI from `examples[].results` at render time. The `% (n/N)` figure always agrees with the rows on screen, and it keeps agreeing when a split filter or tag filter is applied. The developer only supplies per-case data: a `split` of `"train"`, `"val"` or `"test"`, the `tags`, and each variant's rep results.

```json
{
  "id": "es-014",
  "prompt": "Check: Yo sabo la respuesta.",
  "split": "test",
  "tags": ["spanish"],
  "results": {"baseline": [{"scores": {"correct": 1}}]}
}
```